add-missing-data, included in the Whatagraph Marketing plugin for Claude, brings figures that live outside the connected ad platforms into Whatagraph. Those figures can be spend, revenue, leads or plans. The stated aim is that totals cover the whole budget. The plugin's Claude marketplace listing names TV, radio, print, influencer, affiliate and retail media spend as examples of what it brings in.